**Q: On my Claude connector's credentials form, both the client ID and the secret are optional. Does the connection just error out when someone skips them?**

No. On a `custom_connection` form, where customers enter their own OAuth client at connection time, Claude has defined behavior for each blank optional field.

When the user leaves the optional client secret blank, Claude uses the client ID as a public client.

When the user leaves the optional client ID blank, Claude falls back to its standard order:

1. Anthropic-held credentials for that URL, if Anthropic holds any
2. A Client ID Metadata Document (CIMD)
3. Dynamic Client Registration (DCR), which needs a `registration_endpoint` on the authorization server